**`tool_use_id`: do I generate it?**

No, you copy it. When Claude calls a tool through the Messages API, its response includes a `tool_use` block with an `id`, for example `toolu_abc123`. That value ties the call to its result, so the `tool_result` block you send back carries it in `tool_use_id`. With the response JSON stored in `$response`, a shell script can read it using `jq`:

```bash
echo "$response" | jq -r '.content[] | select(.type == "tool_use") | .id'
```

The matching result block then looks like this:

```json
{"type": "tool_result", "tool_use_id": "toolu_abc123", "content": "72°F and sunny"}
```

Watch the naming: the field is `id` on the `tool_use` side and `tool_use_id` on the `tool_result` side, and both hold the same string.